One change resolves two refused deletes of new projects experience content in the Claude Compliance API: use a key whose coverage is the project's organization alone. The first refusal arises when the key can delete only in its own organization and the project lives in another. That 403 lacks an error code and opens with `Your API key can delete this kind of`. The second calls specifically for a Compliance Access Key and carries the error code `organization_requires_own_api_key`.